The `cease-desist` skill belongs to IP Legal, an intellectual property plugin in the Claude marketplace. It operates in two modes. In send mode, it drafts a cease-and-desist letter. In receive mode, it triages a cease-and-desist letter that the user received. The plugin's listing says to use the skill when asserting rights against an infringer with a demand letter calibrated to the user's enforcement posture.